Over 50% less time spent on Excel modeling tasks is the result that customers reported when using Claude Sonnet 4.5 through Crunched, according to Anthropic's case study of that company. The same case study also gives a figure of up to 50% for investor and advisor workflows, which it attributes to the use of both Claude Sonnet 4.5 and Claude Opus 4.5. Crunched is an AI Excel analyst that serves consulting, banking, private equity and investment firms.